The "good shape indicators" in the risk assessment skill (Skill 2) of Anthropic's bio-research plugin describe a research project with a healthy risk profile. There are five. The highest-risk tests happen in the first 6 months. Multiple paths to success exist. Clear plans cover what to do if key assumptions fail. Risk is distributed across the timeline. The work tests assumptions rather than confirming hopes.